Suppose an agent in a Claude Managed Agents session is midway through its work and the application needs to break in. The event for interrupting a running agent is `user.interrupt`. When the application instead has something to say on the user's behalf, the event that carries a user message is `user.message`. The client posts either type to the session's events endpoint, `/v1/sessions/{id}/events`.